Claude Platform on AWS lists no Mythos model for interleaved thinking, the feature that lets Claude reason between tool calls. Its Fable, Opus, Sonnet and Haiku coverage equals the Claude API's, in the Messages API and Managed Agents: Fable 5, 5.1 and 5.2; Opus 4.6, 4.7, 4.8, 5, 5.5 and 5.6; Sonnet 4.6, 5, 5.5 and 5.6; and Haiku 5.5. Claude Opus 4.5 and Claude Haiku 4.5 appear only as a Messages API beta requiring the deprecated extended thinking.